# Support reply: "Empty logs, and now the card says Needs vault"

Thanks for the details about your MCP tunnels quickstart setup. MCP tunnels on Claude Platform are in research preview, and both things you describe can occur in a working local Docker Compose stack.

**The empty logs.** You checked immediately after `docker compose up -d`. That one command starts all three containers (`mcp-proxy`, `cloudflared` and the sample server `hello-mcp`), and they need several seconds. Repeat the checks on your Mac:

```bash
docker compose logs mcp-proxy | grep "route configured"
docker compose logs cloudflared | grep "Registered tunnel connection"
```

A healthy start gives four `Registered tunnel connection` lines from `cloudflared` and one `route configured` line, naming `echo`, from the proxy.

**The label on the card.** While you build the agent in the Claude Console, the MCP server card may display **Needs vault** or **Connect**. Skip either one for this test, because the sample server asks for no authentication.

**What does need attention.** In the session flow at `platform.claude.com/sessions`, choose an environment before you press **Create session** the final time. The Console may warn that this environment blocks MCP servers. If it does, consult the "Use the tunnel in an agent" guidance.

**How to know you are done.** In the new session, send:

> Use the hello tool to greet tunnel.

A tool call followed by its result means the tunnel is verified end to end.